Two older agents at a school-timetable company still ask a second model for guidance, and the new maintainer wants that gone. One agent also has helpers for rooms and staff; the other has none. Both are Claude Managed Agents (beta) agents whose `multiagent` block has the older `coordinator` type, where the advisor (the model consulted mid-turn) is an entry in the `agents` list.

For the agent with helpers, resend the `multiagent` block, still of type `coordinator`, with the advisor entry left out of `agents`. For the agent whose only entry was the advisor, send:

```json
{"multiagent": null}
```

Neither should get `{"type": "multiagent_20261001", "advisor": {"type": "disabled"}}`. That form suits agents already on the newer type. Here it would change the type, which replaces the whole block, drops the `agents` list, and sets `subagents` and `workflows` to their defaults, which are on.